Every question asked by `modernize-review`, the business-rule review command in the code-modernization plugin for Claude Code, offers three options:

- **Right**: the rule is correct and wanted.
- **Wrong, or not wanted**: the rule misdescribes the code, or the code does this today but should not.
- **Not sure**: the rule needs a discussion.

Instead of choosing, the person can type a note saying what is right or what question needs answering. The command tells Claude to keep that note in the person's words and to stop when they say to.